# Worked Example: Producing Segment 2 in the Same Voice with QuickDesign

Suppose `seg1.mp4` already exists, generated through the QuickDesign CLI with Seedance 2.0 R2V (reference-to-video) and native audio. The next clip should have the same speaker saying a new line. QuickDesign's voice-continuity workflow handles this by turning segment 1's soundtrack into a voice reference.

The CLI has a command for the extraction:

```bash
quickdesign video extract-audio seg1.mp4 -o seg1-audio.mp3
```

Raw ffmpeg is the fallback:

```bash
ffmpeg -y -i seg1.mp4 -vn -acodec libmp3lame -q:a 2 seg1-audio.mp3
```

The resulting file has to fit the limits on audio references: mp3 or wav format, 2-15 seconds long, and 15MB or less. The `--reference-audio` flag can be repeated, up to 3 references in one call, though this example uses one. No manual upload is needed, since the CLI uploads a local path automatically.

Segment 2 follows this pattern, as does every later segment:

```bash
quickdesign video generate \
  --provider seedance \
  --reference-image <same-or-different-image> \
  --reference-audio ~/path/to/seg1-audio.mp3 \
  -p "<scene + 'The person says: \"...\"' + no-music + no-subs + 9:16>" \
  --duration 12 --resolution 1080p --aspect-ratio 9:16 \
  --wait -o segN.mp4
```

Segment 1's image can be reused, or a new one supplied. The prompt describes the scene, quotes the new line, and asks for no music, no subtitles and 9:16 framing.

Audio generation must remain enabled. Supplying a reference does not replace `--generate-audio`, because the mp3 is only an anchor for the voice character. Seedance 2.0 R2V creates segment 2's dialogue audio natively and matches it to the voice in the reference.